**How long personal account holders have to move into Claude Enterprise**

An employee who signed up for a personal Claude account with a work email has 30 days to move once the company brings its email domain into a Claude Enterprise organization. The countdown begins at the moment the admin initiates the domain claim, so the initiation date sets the deadline. This period is called the migration window, and it applies to members whose personal accounts on that domain already exist at the time of the claim.